**So `claude.exe` is sitting in my `.local\bin` folder, but Command Prompt says `claude` is not recognized. What now?**

Most likely the Claude Code install folder isn't in your PATH, the list of directories that CMD searches for programs. You can check in Windows CMD with:

```batch
echo %PATH% | findstr /i "local\bin"
```

If nothing prints, the folder is missing. Open System Settings, go to Environment Variables, and add `%USERPROFILE%\.local\bin` to your User PATH variable. Restart your terminal afterward, then verify:

```batch
claude --version
```

Should `claude` still be missing in a terminal that runs inside an editor, quit and reopen the editor too, because that terminal takes its PATH from the editor.